Two teams at a furniture retailer disagree after a breach. Operations wants every key from the affected install destroyed today, while the security team says it needs the material as evidence for its investigation.

The compromise response for an MCP tunnel in Claude Enterprise serves both, as long as the order is right. If the security team needs evidence, one copy of the tunnel's stored credentials goes into encrypted offline storage first, and that copy is kept. Deletion comes after.

The scope of the deletion is wider than the running install. It includes the retailer's own certificate authority (CA), if it deployed one, and each other backup of the credentials. Backups are deleted when no install uses the CA. The single evidence copy is the exception and survives the cleanup.